Stored keys, a host, an Owner's account, or setup and connect tokens together: if any of these, or anything else, could be exposed in a Claude Enterprise MCP tunnel incident, the guidance on when to respond to a compromise gets consulted first. A narrower incident, where just one kind of token is out, fits the leaked-token steps. Within those steps, a setup token leak skips the last one, because new connect tokens are deployed only after a connect token leak.